The `client.userProfiles` namespace in the Claude API TypeScript SDK is non-beta and supplies the profile ids that message requests can reference. A profile is obtained with `.create(...)`, `.retrieve(id)` or `.list()`. Its id is then passed as `user_profile_id` on `client.messages.create`, as in this request, where `profileId` holds that id.

```typescript
const response = await client.messages.create({
  model: "claude-opus-5-6",
  max_tokens: 16000,
  user_profile_id: profileId,
  messages: [{ role: "user", content: "What is the capital of France?" }],
});
```